**Q: Claude skipped two of my instructions and stopped partway through a long job in Cowork. Is something broken?**

Those are the two signs that Claude's effort setting may be too low for the task: instructions get missed, or long work wraps up before it's finished. Effort governs how thoroughly Claude works on its own before returning an answer, and at low levels it thinks more briefly and runs fewer checks.

Turn the effort up, ask again and watch whether the new answer follows your instructions. The same advice applies in Claude Chat. Expect the higher level to take longer and to use more of your usage limit.